A dance studio's PHP booking site lets staff share class rosters with a scheduling agent. When the salsa class is cancelled, the site's workaround is to tell the agent to ignore that roster, though the file stays attached.

Claude Managed Agents (beta) can remove a file from a running session with `DELETE /v1/sessions/{session_id}/resources/{resource_id}`. The resource ID is returned when the file is added or when the session's resources are listed. The SDK methods are:

- PHP: `$client->beta->sessions->resources->delete()`
- Python, TypeScript and Ruby: `client.beta.sessions.resources.delete()`
- Go and C#: `client.Beta.Sessions.Resources.Delete()`
- Java and Rust: `client.beta().sessions().resources().delete()`
- CLI: `ant beta:sessions:resources delete`

The studio's Python maintenance script should watch the argument order, since the resource ID is positional and the session is a keyword:

```python
client.beta.sessions.resources.delete(resource.id, session_id=session.id)
```